**Letting one call through and stopping another (Python)**

With two tool calls awaiting approval in a Claude Managed Agents (beta) session, Python code can release one and refuse the other by sending events to that session. The refusal carries a `deny_message` explaining why.

```python
client.beta.sessions.events.send(
    "sesn_011CZkZAtmR3yMPDzynEDxu7",
    events=[
        {
            "type": "user.tool_confirmation",
            "tool_use_id": "sevt_011CZkZbMpR8aS3Wtv5Yq2Ln",
            "result": "allow",
        },
        {
            "type": "user.tool_confirmation",
            "tool_use_id": "sevt_011CZkZcNqT9bT4Xuw6Zr3Mo",
            "result": "deny",
            "deny_message": "Do not create issues in the production project. Use the staging project.",
        },
    ],
)
```

Both decisions go through one method, `client.beta.sessions.events.send`.